# Questions and answers: reading the session returned by Create Session

These questions concern the object that `POST /v1/sessions` returns when a Managed Agents session is created in the Claude API (beta).

**How is the object identified?**
It has `type: "session"` and an `id` string.

**What does `agent` contain if the request sent only an ID string?**
It contains a resolved definition. A bare ID in the request pins the agent's latest version, an object with id and version selects a specific one, and in either case the response's `agent` is a snapshot from session creation time.

**Can `execution_identity` be missing?**
No. This execution principal, snapshotted from the agent, is always present. When runs carry no customer-named principal, it appears as:

```json
{"type": "service_account"}
```

**What does a null `multiagent` mean?**
The agent is single-threaded, with no multiagent orchestration configuration.

**What are the non-null forms?**
There are two, distinguished by `type`. The `"coordinator"` form lists, in `agents`, the full agent definitions that the coordinator may spawn as session threads. The `"multiagent_20261001"` form is a configuration copied to the session at creation, made of the members `advisor`, `subagents` and `workflows`.

**What is an advisor entry in a coordinator roster?**
It is an item with `type: "advisor"` and a `model` string holding the advisor model id. The session's primary thread may consult that model mid-turn.

**Does each thread agent repeat the roster?**
No. A thread agent's definition leaves the multiagent roster out, and it should be read from the session's `agent` field.